**Q: While working on my MCP App I keep tweaking `claude_desktop_config.json`, and each time I quit Claude Desktop and relaunch it so the edit gets picked up. That's the only way, right?**

No, a restart isn't needed. Claude Desktop's **Developer** menu has a **Reload MCP Configuration** item. Save your edit to `claude_desktop_config.json`, select that item, and Claude Desktop applies the change while it keeps running.

The **Developer** menu appears in the menu bar once Developer Mode is enabled. If you don't see it, open **Help > Troubleshooting** and click **Enable Developer Mode**, then use **Developer > Reload MCP Configuration** after each edit to the file.